The VillageSQL Skills plugin, listed in the Claude marketplace for VillageSQL (MySQL with extensions), includes three skills and one further component. The skills are `vsql-docs`, which answers questions from published documentation, `vsql-extension-builder`, which builds extensions, and `vsql-install-server`, which gets a server running. The further component is called Villagesql Docs, and it connects to villagesql.com.